**Never scanned, still scanning, or no result: telling them apart**

Three situations leave a Claude Enterprise plugin's served version without a finished scan, and the Plugins API shows each differently. No scan ever ran: the entire field is `null`. A scan is under way: the status reads `processing`. No result can be reported: it reads `errored`. A finished scan reads `completed`. After repeated scans, an earlier completed scan takes precedence over a later running or errored one, with the newest completed scan shown. All of this is exposed through `content_scan` and its `status`.